How long should a mismatch sit before someone is told? A developer at a tool-rental marketplace added a fixed delay to every alert from the job that compares logged security sign-offs with live results.

The Compliance API's daily Security posture check uses three timings for a Look into verdict, depending on the decision-table row:

- **Most rows:** act only when the next run that reads the organization shows the same verdict again.
- **Row 6**, where the Security posture page may show a failing check as Passed: act at once, with no wait.
- **Rows 10 and 11**, where the store lacks an activity: follow the placeholder rules instead. Read the Activity Feed again, and store and flag a placeholder only if nothing arrives within 15 days. On the organization's first run, store it at once with no review.